The five roles in Claude Academy's AI Fluency for Scientists (beta) course are ways of dividing one research workflow between a person and an AI. They are named "You at the front", "You in the middle", "You at the back", "You running the system" and "You calibrating the system". None of them is best. The right choice depends on the work and on where the person's judgment matters most, and the person stays accountable for the work in every role.